The amateur astronomers who run a hilltop observatory depend on a tangle of old Python scripts to plan their telescope nights. One member wants a saved programming helper, built on the newest Claude Opus model, that anyone in the club can call on to repair them.

That helper is an agent in Claude Managed Agents: a reusable, versioned configuration of model, system prompt and tools. The feature is in beta (header `managed-agents-2026-04-01`), and the Python SDK method sits under `client.beta`:

```python
agent = client.beta.agents.create(
    name="Coding Assistant",
    model="claude-opus-5-6",
    system="You are a helpful coding agent.",
    tools=[
        {"type": "agent_toolset_20260401"},
    ],
)
```

The ID `claude-opus-5-6` names the newest Claude Opus model. The `agent_toolset_20260401` entry grants the pre-built tools for writing code, reading files, searching the web and more, under the default `always_allow` permission policy unless another is configured. The example assumes that `client` is already set up.